A `503` status is a possible Plugins API response while a Claude Enterprise organization's customer-managed encryption key is unavailable. It can come back from reads, lists, archive downloads, plugin and version creates, served-version changes, and deletes. The `400` errors `cmek_key_disabled` and `cmek_key_network_blocked` are therefore not the only failures during such an outage.